**Q: I need the routing key for a monitoring tool. I can list a PagerDuty service's integrations with a GET on `/services/{id}/integrations`, can't I?**

No, that path has no list GET. The pagerduty-api reference in Anthropic's claude-tag-plugins repository says to read a service's integrations through the service itself:

```
GET /services/{id}?include[]=integrations
```

An integration provides a routing key for monitoring systems: its `integration_key` is the routing key for the Events API. To create one, send `POST /services/{id}/integrations` with this body:

```json
{"integration":{"type":"events_api_v2_inbound_integration","name":"..."}}
```

A single integration can be read or updated with GET or PUT on `/services/{id}/integrations/{iid}`.